**Decision guide: do you need `/corporate-legal:matter-workspace`?**

The `matter-workspace` skill belongs to the corporate-legal (Corporate Counsel) plugin in Anthropic's claude-for-legal repository. It manages matter workspaces, each of which keeps one client's or engagement's context away from every other. Whether it is useful to you depends on how many clients you serve.

**You are in-house with one client.** You do not need it. Workspaces are off by default, and the plugin works from practice-level context. If you run the command anyway, the skill directs Claude to begin by reading this file and checking its `## Matter workspaces` section:

```
~/.claude/plugins/config/claude-for-legal/corporate-legal/CLAUDE.md
```

When `Enabled` shows `✗`, Claude is to explain that workspaces are off. The skill tells it not to raise an error, because the disabled state is the expected one for in-house users.

**You are in private practice and chose that setting at cold-start.** Cold-start is the plugin's setup interview, and it turns workspaces on for private-practice users. Multi-client practitioners at solo, small-firm or large-firm practices are the audience for this thin file-management layer. The plugin's substantive skills read it when they have to know which matter they are working in.

**You were set up as in-house but really work across multiple clients.** Two routes are open. The one that Claude is told to suggest is to run the interview again and select a private-practice setting:

```
/corporate-legal:cold-start-interview --redo
```

The other is to edit the `## Matter workspaces` section in the practice-level CLAUDE.md directly. For as long as `Enabled` remains `✗`, the skill does not run.